Priya maintains a build pipeline and wrote a small script that inspects the output of the JavaScript Claude runs in her sessions. She attached it to the hook that fires when a prompt is submitted. After she updated Claude Code, the script stopped seeing that output.

She uses Code Mode, the experimental Claude Code feature in which Claude writes JavaScript that makes several tool calls in one step. On Claude Code v2.1.328 or later, `UserPromptSubmit` hooks don't receive code output. Having an administrator set the hook in managed settings doesn't change that.

The check belongs in a `PostToolUse` hook that matches `REPL`, the tool that runs the code. That hook reads the output from `tool_response`, which has fields such as `code`, `result`, `stdout`, and `stderr`. The same hook also runs when background code finishes and when code throws an error.